**Q: We change our ticket offers a lot during a season. Am I right that the Ticket Tailor plugin for Claude has tools to set up, edit and remove discounts, and not just view them?**

Yes. The Ticket Tailor plugin's listing in the Claude marketplace names discounts among the things that event organisers can manage, and it lists five discount tools. Setting up, editing and removing correspond to `discount_create`, `discount_update` and `discount_delete`. Viewing is covered by two more tools, `discount_by_id_get` and `discounts_get`. Going by the names, the first retrieves a single discount by its ID, and the second, with the plural "discounts", retrieves more than one. They work with a Ticket Tailor box office account.